One traveler on a trip-itinerary site spent Sunday tidying the list of outside apps attached to his Claude account. On Monday the site's attempt to renew his session failed, although the same call had worked all month.

The site uses Sign in with Claude (beta), and its token refresh returned `invalid_grant`. One cause of that error is the user unlinking the app on claude.ai, in **Settings > Account** under **External apps you signed in to with Claude**. Unlinking ends the sign-in connection, the lasting link between app and account, and the refresh token stops working at once.

The site should treat him as signed out and send him to sign in again with offline access, which makes a new connection. The error alone doesn't prove an unlink: **Log out of all devices**, or an expired or replaced refresh token, also yields `invalid_grant`.